`auth: .apiKey(...)` and `auth: .appAttest(clientID:)` divide the work by run destination in Claude for Foundation Models, the beta Swift package for calling Claude through Apple's Foundation Models framework. App Attest, Apple's app-integrity service, can't run in the Simulator or on hardware without a Secure Enclave, so the API key covers Simulator iteration and App Attest covers real devices. Never release with `.apiKey`: anyone can extract the key from a shipped app.

```swift
// Simulator, development only
ClaudeLanguageModel(name: .sonnet5, auth: .apiKey("YOUR_API_KEY"))

// Physical device
ClaudeLanguageModel(name: .sonnet5, auth: .appAttest(clientID: "clid_..."))
```